# Questions before deploying a fork of riv2025-long-horizon-coding-agent-demo

These answers follow LEARNINGS.md in Anthropic's archived repository for the AWS re:Invent 2025 demo.

**Which GitHub secrets are required?**
Three: `AWS_ACCESS_KEY_ID`, `AWS_SECRET_ACCESS_KEY` and `AWS_AGENTCORE_ROLE_ARN`.

**Which repository variables does each workflow need?**
Every one of the 5 workflows uses `AWS_REGION`. In addition, `agent-builder.yml` and `stop-agent-on-close.yml` use `AGENTCORE_AGENT_ID` and `AWS_ACCOUNT_ID`, and `issue-poller.yml` uses `AUTHORIZED_APPROVERS`. The longest list belongs to `deploy-preview.yml`: `APP_CDK_STACK_NAME`, plus four values from the CDK outputs, namely `SCREENSHOTS_BUCKET_NAME`, `PREVIEWS_BUCKET_NAME`, `PREVIEWS_CDN_DOMAIN` and `PREVIEWS_DISTRIBUTION_ID`.

**Does `issue-poller.yml` still need edits for hardcoded values?**
No. Its `check-session-health` job had been missing `role-to-assume`, but that was found and corrected during deployment.

**What if the shell already exports `AWS_REGION`?**
Deployers must `unset AWS_REGION` or override it each time they run `make`, and LEARNINGS.md recommends that the README say so. It also advises dropping the top-level `export AWS_REGION` from the Makefile and keeping the target region in a non-exported variable such as `CF_REGION`, passed explicitly only where needed.

**Did every file default to the same Claude model?**
They did not. The Makefile's `DEFAULT_MODEL` and the fallback in `bedrock_entrypoint.py` shared `us.anthropic.claude-opus-4-6-v1`. A `claude-sonnet-4-5` ID with a `:0` version suffix sat in `src/config.py`, differing in both model and format, and `docker-compose.yml` used a `claude-opus-4-5` ID.

**Was the `docker-compose.yml` ID valid for Bedrock cross-region inference profiles?**
It was not, because it used a non-Bedrock format with no `us.` prefix.